**Q: Writing up the "scope" line for a Claude API cost audit. Is a list of files enough?**

Files are one of three parts.

- **Code covered:** the files or directories named in the request. If none are named, it is every place the project calls the Claude API, including request builders, agent loops, and batch jobs.
- **Traffic classes:** the distinct workloads in that code, such as an interactive path and a nightly job. Profiling, ranking, and validation all run per class.
- **Platform:** first-party Anthropic API, Claude Platform on AWS, Claude Models on Google Cloud (Anthropic managed), Bedrock, Vertex, or Foundry. Feature availability varies, which limits the usable cost levers.